Only a few characters of JSON came back, far fewer than the request allowed, so a token limit seems an unlikely cause. With structured outputs on the Claude API it can still be the cause. A cut-off response may end ahead of the limit, with empty, brief or partial output that might not fit the schema. Thinking, which many models have on by default, draws on the same allowance, and unreturned output can too. The marker to look for is `stop_reason: "max_tokens"`.